**The summary arrived, but requests didn't shrink**

A developer on the Claude API, Claude Platform on AWS, or Claude in Microsoft Foundry may expect a message thread (beta) to get lighter once the API summarizes it. Under the SDK thread helper, the next turn instead meets a 404, and the helper either abandons `thread` or resends everything along with the summary block. The API might not store a conversation with messages ahead of that block, which leads to a replay each turn or to dropping `thread`. This sequence follows `stop_reason: "compaction"`, and the application has to manage it.